**Advisors when migrating to Claude Sonnet 5.6**

An advisor that worked with your previous model may be rejected by Claude Sonnet 5.6, and any rejected advisor has to be replaced. The advice itself should be expected in encrypted form. This Messages API migration step is listed for five starting models: Claude Sonnet 5.5, Sonnet 5, Sonnet 4.6, Haiku 5.5, and Haiku 4.5. The checklists for Claude Sonnet 4.5 and Sonnet 4 don't include it.